**So I interrupted my Managed Agents session and figured that killed the workflow run too. Now should I go archive the run's threads? How would I even spot them?**

The interrupt didn't end the run. In Claude Managed Agents (beta), `user.interrupt` stops the agent while it runs, and it ends no workflow run.

Archiving isn't your task either, because the server archives a workflow run's threads itself. To identify those threads, look at the `session.thread_created` event for each one. Its `workflow_run_id` field holds the run's ID when the thread belongs to a workflow run and `null` for any other thread. SDKs express that empty value in their own way: `None` in Python, `nil` in Ruby, `Optional.empty()` in Java, and `""` in Go.